**The curator changed her mind halfway through**

A museum's collections tool has an agent captioning eight thousand scanned photographs. A curator halts it to rephrase her instructions and assumes everything is now frozen.

In Claude Managed Agents (beta), a large job like this can be a workflow run: a program that the agent wrote, executed by the server in the background across many agent threads. A `user.interrupt` event sent with no `session_thread_id`, or with the primary thread's ID, stops the agent's turn. It ends no run.

```python
# Python SDK
client.beta.sessions.events.send(
    session_id,
    events=[{"type": "user.interrupt"}],
)
```

Afterward the session's runs might pause or keep running, and their events might not show which. The tool should therefore label the captioning job as still open. If the curator wants it gone, the tool sends a `user.message` asking the agent to stop its runs.